Each time a support manager starts a new Slack thread with `@Claude`, he pastes the same opening line: customer summaries must list the oldest tickets first. His teammates forget the line, so their summaries come out in a different order.

Channel memory in Claude Tag, Anthropic's hosted Slack app, removes the repetition. Channel memory is the set of instructions that Claude keeps for one channel and reads in every session there. Each thread is its own session, so an instruction that should persist beyond one thread belongs in memory. The manager tells Claude once:

```text
@Claude remember for this channel: customer summaries list the oldest tickets first
```

Claude then reads that instruction in every session in the channel, including the threads his teammates start. The instruction is kept for that one channel.